Two deployments of the same Claude agent can behave differently when a web search or code execution turn pauses: one carries on unaided, while the other quietly stops and presents the paused turn as its final message without an error. The installed SDK version explains the gap. Automatic `pause_turn` resumption in the beta tool runner starts with Python `anthropic` 1.1.0 and TypeScript `@anthropic-ai/sdk` 0.121.0. On anything older, the application has to resume paused turns in a manual loop.